**Taking Claude out of one cross-workspace Slack channel**

Sometimes only one channel needs to be free of Claude, and that channel spans several workspaces in a Slack Enterprise Grid. Removing Claude Tag from that channel does the job, with the caveat that a member is able to add it again afterward. Type this command in the channel you want Claude to leave:

```
/remove @Claude
```